Some error responses from the beta Claude Tag API for Claude Enterprise organizations arrive without rate-limit headers, because they were rejected before the budget check. This happens with a bad key, scope, or headers, with the `404` that an organization without the API receives, and with the access error for an organization not enabled for changes or under a restricted compliance configuration. Any request that does reach the check, successful or not, returns that budget's `anthropic-ratelimit-requests-limit`, `anthropic-ratelimit-requests-remaining`, and `anthropic-ratelimit-requests-reset`.